A Model Context Protocol (MCP) server moving from the experimental `2025-11-25` tasks feature to the Tasks extension has to change what it advertises as well as how it handles tasks. Under SEP-2663, created on 2026-04-27, the server MUST switch to the declaration `io.modelcontextprotocol/tasks`. Keeping the old declarations next to it is forbidden (MUST NOT) on every protocol version that includes the extension. The declarations to retire, which lie outside the extension, are `tasks.requests.*`, `tasks.cancel` and `tasks.list`.